A backend engineer at a recruiting firm has an analysis service ready, but nothing from the firm's Zoom interviews reaches it yet. He wants to know what to do first and what comes next.

The AI Integration guide in the Zoom plugin, from Anthropic's knowledge-work-plugins repository, sets up RTMS (real-time media access to Zoom meetings) for AI in two steps. Step one is to configure an RTMS app in the Marketplace and enable three streams: audio, video and transcript. Step two is to handle a webhook, an HTTP request sent to his server, to obtain the connection details. The guide's code comments state the order:

```javascript
// 1. Configure RTMS app in Marketplace
// Enable: Audio stream, Video stream, Transcript stream

// 2. Handle webhook to get connection details
```

With the details from that webhook, his server starts the AI processing pipeline.